**Q: Outcomes for Managed Agents. Claude API only, or elsewhere too?**

Elsewhere too. Outcomes in Claude Managed Agents are offered on three platforms:

- Claude API
- Claude Platform on AWS
- Claude Models on Google Cloud (Anthropic managed)

The status is beta on each of the three, and it is beta on every model as well. An outcome is a description of the finished result paired with a rubric, a markdown list of criteria that a grader uses to evaluate the agent's work so that the agent can revise it. You use the feature through the Managed Agents API, which is itself in beta, and it requires the beta header `managed-agents-2026-04-01`.